**Q: Someone told me the risk and compliance people on an AI agent project only need to be part-time, about a quarter each. Is that what Anthropic recommends?**

Yes. The resourcing suggestions in Anthropic's financial services guide to building autonomous AI agents allocate 0.25 FTE (full-time equivalent) to each of three risk and compliance roles: a model risk manager with SR 11-7 expertise and a quantitative background, a compliance analyst versed in FINRA/SEC regulations and AI governance, and information security. Business stakeholders receive larger allocations in the guide. It suggests 1-2 FTE business analysts for requirements gathering, 1 product owner for stakeholder management, prioritization and user testing coordination, and 0.5-1 training lead for user adoption and documentation.